Before he writes any code, Omar, an IT administrator at an architecture firm, wants a checklist of what must exist for an internal tool to read Zoom meeting information and follow meetings live.

The meeting-details-with-events guide in the partner-built Zoom plugin for Claude (anthropics/knowledge-work-plugins repository) lists four prerequisites. The first is a Zoom app that uses OAuth or Server-to-Server OAuth. The second is the `meeting:read` scope, a permission the app needs for the REST API call that retrieves meeting details. The third is event subscriptions configured for meeting events, so that Zoom has something to send. The fourth is an HTTPS endpoint for receiving webhooks, the notifications Zoom delivers when meetings start, end or change participants. For scope validation and permission checking, the guide points to the plugin's Authorization Patterns reference.